**Q: Anthropic Python SDK: which argument gives me automatic prompt caching, and does it go inside `messages`?**

It goes outside. Pass `cache_control={"type": "ephemeral"}` as a top-level argument of `client.messages.create(...)`, beside `model`, `max_tokens`, `system` and `messages`:

```python
client = anthropic.Anthropic()

response = client.messages.create(
    model="claude-opus-5-6",
    max_tokens=1024,
    cache_control={"type": "ephemeral"},
    system="You are a cooking assistant who suggests weeknight meals.",
    messages=[
        {"role": "user", "content": "What can I make with lentils and spinach?"}
    ],
)
print(response.usage.model_dump_json())
```

The system puts the cache breakpoint, the point up to which the prompt is cached, on the last cacheable block. As you append turns, the breakpoint moves forward with them. Later requests that begin with the same prefix reuse the cached content with no extra code.